**Q: To drop one person from a Zoom Phone monitoring group, I just send DELETE to `/monitor_members`, don't I?**

A: No. That call is `removeMembers`, and it removes all monitors or monitored members from the group. Removing a single member takes a longer path that identifies the member by extension ID:

```
DELETE /phone/monitoring_groups/{monitoringGroupId}/monitor_members/{memberExtensionId}
DELETE /phone/monitoring_groups/{monitoringGroupId}/monitor_members
```

The first line is `removeMember`, which removes one member. The second line, with no member ID at the end, is `removeMembers`. The two operation IDs differ by a single trailing letter. Both Zoom Phone API calls are listed in the endpoint inventory of the Zoom plugin in Anthropic's knowledge-work-plugins repository.